**Q: We're rewriting both our paid leave and parental leave policies. How does claude-for-legal's policy-drafting skill describe the state differences on those two?**

The `policy-drafting` skill in Anthropic's employment-legal plugin lists both among the common topics with jurisdictional variance, each for a different reason.

For paid leave, the skill points to state mandates in CA, NY, CO, WA and other states. Those mandates differ in accrual rates, in what the leave can be used for, and in carryover.

For parental leave, it describes layering: state programs sit on top of FMLA. Its examples are CA PFL and NY PFL, and it marks that list as open-ended.